**Study card set: Claude 4-series models, platforms and the Python call for JSON outputs**

**Card 1.** *Which Claude 4-series models support structured outputs, the features that make Claude's responses follow a schema?*
Six do. Four are Opus models: `claude-opus-4-8`, `claude-opus-4-7`, `claude-opus-4-6` and `claude-opus-4-5-20251101`. The others are `claude-sonnet-4-6` and `claude-haiku-4-5-20251001`. Separate guidance covers Claude 5.5 and earlier models.

**Card 2.** *Is the Claude API the only place with stable support?*
No. Support is also stable on Microsoft Foundry, on two Google Cloud offerings (Claude Models on Google Cloud, Anthropic managed and Google managed), and on Amazon Bedrock, Amazon Bedrock (bedrock-runtime) and Claude Platform on AWS.

**Card 3.** *Write the Python SDK call for JSON outputs, the feature that sets the response format.*

```python
from pydantic import BaseModel
# ...


class ContactInfo(BaseModel):
    name: str
    email: str


client = Anthropic()

response = client.messages.parse(
    model="claude-opus-5-6",
    max_tokens=1024,
    messages=[{"role": "user", "content": "Extract the contact: Ana Ruiz, ana@example.com"}],
    output_format=ContactInfo,
)

print(response.parsed_output)
```

The recommended method is `client.messages.parse()`.

**Card 4.** *Where does the JSON appear when the request is made with cURL or the `ant` CLI?*
It appears in the response's text content block.

**Card 5.** *Can a response fail to match the schema?*
It can in rare cases. A stop reason can signal the mismatch on models later than Claude 5.5.